A brand can be registered in QuickDesign's Spy Brands competitor ad library and still arrive with no ads. One explanation is a quiet failure or timeout in the first scrape, `fetchEnrichAndSaveBrandAds()`, usually a 504 on its Playwright fallback path. The other is that the brand simply has no active ads on Meta, something the QuickDesign skill describes as common among premium or editorial brands such as Aimé Leon Dore. Either way, `quickdesign spy add` reports success with `ad_count: 0`.